Two teams at a car rental company merge their tool lists into one booking assistant on the Claude Messages API. Each team had written a custom tool called `check_availability`, one for vehicles and one for child seats. The merged request never reaches Claude: it returns a 400 `invalid_request_error` containing `Tool names must be unique`.

The API returns this error when two entries in `tools` share a name, so every custom tool needs a name of its own. A rename takes two edits. First, change the name in `tools`, for example by calling the second tool `check_seat_stock`. Second, go through `messages` and change the name on each earlier call to that tool.

The same error appears when a custom tool named `wait` sits beside the wait tool for async tools. There the custom tool gets renamed, because the wait tool's name is always `wait`.